A startup founder watching every expense connects QuickDesign to claude.ai and worries that a casual question might quietly spend credits. He also notices the connector seems to look things up more than it makes things, and asks why.

That is by design in Phase 1 of QuickDesign's MCP server, the remote endpoint at `https://app.quickdesign.io/api/mcp`. The quickdesign skill's MCP reference explains that Phase 1 ships read-mostly tools so the OAuth and transport plumbing gets battle-tested before paid generation is added. Its tool table has 10 entries, covering Spy Brands competitor-ad lookups, model listings, cost calculation, saved designs and brand scraping, and every one is listed at a cost of 0. Nine of the ten carry a "(Phase 2)" label in that table. Anything that uses credits is currently available only through the QuickDesign CLI.